A warehouse-robotics team scans its control software with Claude Opus 5.5 directing Claude Sonnet 5.5 subagents. Some budget has been freed, and the obvious idea is to put the strongest model, Claude Fable 5.2, in the directing seat.

On Anthropic's internal defect-search benchmark, that swap bought little: Claude Fable 5.2 as orchestrator in place of Claude Opus 5.5 cost 19% more and scored about the same.

Higher scores came from Claude Fable 5.2 working alone. Across effort levels from `low` to `high`, it scored 3.2 to 7.5 points higher than with Claude Sonnet 5.5 subagents, for 2.2 to 3.4 times the cost. Against Claude Opus 5.5 alone at `high`, it led by 1.6 to 5.9 points, for 1.5 to 2.4 times the cost. The team should test the solo option on its own code.